**Where `mcp__tools__greet` comes from**

To run a custom tool with no permission prompt in the Claude Agent SDK for Python, pre-approve it by its full name in `allowed_tools`; the entry has no say over whether the tool is available. In `mcp__tools__greet`, the middle part is the key used in `mcp_servers` (`tools`, not the server's name `my-tools`), and the last part is the name given to `@tool`. The server under that key is made by `create_sdk_mcp_server`.

```python
@tool("greet", "Greet a user", {"name": str})
async def greet_user(args):
    return {"content": [{"type": "text", "text": f"Hello, {args['name']}!"}]}

server = create_sdk_mcp_server(name="my-tools", version="1.0.0", tools=[greet_user])
options = ClaudeAgentOptions(
    mcp_servers={"tools": server},
    allowed_tools=["mcp__tools__greet"]
)
```